Neither the prompt nor the reply is stored when a zero data retention (ZDR) workload asks Claude for JSON matching a schema. The schema is handled differently: it sits in a cache for as long as 24 hours after it was last used. Covered Models are also subject to restrictions. Because of that cache and those restrictions, Claude Platform describes the ZDR eligibility of this feature, which is called structured outputs, as qualified.